**Q: I just started poking around the Zoom plugin for Claude. Does it say anything about Zoom's example CRM app, or am I on my own there?**

It does. The Zoom plugin, a partner-built Claude plugin in the anthropics/knowledge-work-plugins GitHub repository, has a reference file in its phone skill named `crm-sample-validation.md`. That file reviews Zoom's CRM sample app, hosted at https://github.com/zoom/CRM-Sample, with two aims. One is to pull out useful patterns, such as the app's architecture, environment keys and lifecycle. The other is to record drift issues, meaning contradictions inside the sample and places where it lags behind Zoom's migration docs. The full path in the repository is:

```
partner-built/zoom-plugin/skills/phone/references/crm-sample-validation.md
```